Damages are not the only way to fill the last of four elements in one corporate-law template of Anthropic's litigation-legal plugin, because in equity unjust enrichment or disgorgement can take their place. The preceding three are a fiduciary relationship, a violation of the duty of care, loyalty or good faith, and causation. Subject to whatever the controlling jurisdiction's law adds, drops or rewords, the claim-chart skill's element templates present this list as the baseline for breach of fiduciary duty.